**Remote Control availability under Zero Data Retention and HIPAA**

Remote Control, the Claude Code feature that connects claude.ai/code and the Claude mobile app to a session on your machine, isn't open to every organization. Organizations with Zero Data Retention enabled can't enable it. Organizations with the HIPAA configuration applied can enable it once they have the unified HIPAA configuration. To turn Remote Control off, use the `disableRemoteControl` setting.